`aws_region` is the argument that sets the AWS region when you create `AnthropicBedrockMantle`, the Python client for Claude in Amazon Bedrock (`bedrock-mantle`). The class is imported from `anthropic` after running `pip install -U "anthropic[bedrock]"`. Requests go through `client.messages.create`, here with the model ID `anthropic.claude-opus-5-5`.

```python
from anthropic import AnthropicBedrockMantle

client = AnthropicBedrockMantle(aws_region="us-east-1")

message = client.messages.create(
    model="anthropic.claude-opus-5-5",
    max_tokens=1024,
    messages=[{"role": "user", "content": "Hello, Claude"}],
)
```